`safeguards_storage`, `transcripts_storage` and `external_key_id` change spelling in some Claude Platform SDKs. These Admin API fields set the bucket and the optional customer-managed key for a new Enterprise Frontier Safeguards (EFS) workspace. The SDK names are:

- Java: `safeguardsStorage`, `transcriptsStorage`, `externalKeyId`
- PHP: `safeguardsStorage`, `transcriptsStorage`, `externalKeyID`
- C# and Go: `SafeguardsStorage`, `TranscriptsStorage`, `ExternalKeyID`

Java and PHP share the storage names but capitalize the end of the key field differently.